A paralegal has an hour to cite-check an overtime answer drafted with Claude and wants to know which citations deserve her attention first.

Anthropic's wage-hour-qa skill, in the employment-legal plugin of anthropics/claude-for-legal, requires every citation to carry a tag showing where it came from. Citations retrieved through a legal research connector are marked `[Westlaw]`, `[CourtListener]` or with the MCP tool name. Web-search citations are marked `[web search — verify]`. Anything recalled from training data is marked `[model knowledge — verify]`, and citations the user supplied are marked `[user provided]`.

Her order of work follows from the tags. According to the skill, citations tagged `verify` carry higher fabrication risk and should be checked first. The skill also instructs Claude never to strip or collapse the tags.